You have found a bad expected value while reviewing the baseline eval of a Claude-powered app, and the first round of `/claude-api hillclimb` (iterating on the app against that fixed eval) has not begun. Only the judge needs to run again. Correct the expected value, or the rubric if that was the flaw, and let the judge score the existing baseline transcripts anew. Generating new model outputs is unnecessary. The procedure is known as re-grading the baseline in place, and it should be finished ahead of round 1.